**Capturing and injecting raw media in a Windows video application**

Some Windows applications need the actual frames of a video session: YUV420 video and PCM audio to capture, or custom audio and video to send into the session. They may also need to join and leave sessions, share a screen or a custom share source, and save a recording to the Zoom cloud. According to the Zoom plugin's `video-sdk/windows` skill in Anthropic's `knowledge-work-plugins` repository, a single C++ library covers each of these jobs: the Zoom Video SDK for Windows.